# Decision guide: where an Azure workload gets its Entra token for the Claude API

With Workload Identity Federation, an Azure workload hands the Anthropic SDK a Microsoft Entra ID token, which is exchanged for an Anthropic access token. The choice here is how to obtain the Entra token. Throughout, `<APP_ID>` means the client ID of the app registration that represents the Claude API audience in your tenant.

**The workload already uses the Azure Identity client library.** Ask `DefaultAzureCredential` for a token with the scope `api://<APP_ID>/.default` and skip direct endpoint calls. The library picks the correct endpoint on every Azure platform, Azure Kubernetes Service (AKS) with Entra Workload Identity included.

**The workload calls endpoints itself on a VM or VM Scale Set.** Send a GET to the Azure Instance Metadata Service (IMDS).

**The workload calls endpoints itself on App Service, Functions or Container Apps.** Send a GET to the address held in the `IDENTITY_ENDPOINT` environment variable. IMDS is not reachable there.

| | VM, VM Scale Set | App Service, Functions, Container Apps |
| --- | --- | --- |
| URL | `http://169.254.169.254/metadata/identity/oauth2/token` | value of `IDENTITY_ENDPOINT` |
| Header | `Metadata: true` | `X-IDENTITY-HEADER` set to the value of `IDENTITY_HEADER` |
| `api-version` | `2018-02-01` | `2019-08-01` |
| `resource` | `api://<APP_ID>` | `api://<APP_ID>` |

Either endpoint returns JSON whose `access_token` field holds the Entra token. When a resource has multiple user-assigned identities, adding `client_id=<IDENTITY_CLIENT_ID>` to the request params selects one.

Whichever route you take, the token reaches the Anthropic SDK through one option whose name depends on the language. Python calls it `identity_token_provider` and TypeScript `identityTokenProvider`. PHP uses `identityProvider`, C# uses `IdentityTokenProvider`, and Go uses `option.WithFederationTokenProvider()`. In Java it is `IdentityTokenConfig`, and in Rust `.identity_token()`.